**Q: Claude Platform on AWS. Separate customer org and internal org. Which one applies for EFS, and how does the internal one get it?**

The customer-serving organization applies. When a company on Claude Platform on AWS serves customers from a separate organization, that organization submits the application for Enterprise Frontier Safeguards (EFS), which is in beta.

For the internal organization, go through your Anthropic account team. Contact them to use EFS there, and do not open the Verification Portal (Anthropic's site for applying to programs) from the internal organization. The same guidance holds for Claude Models on Google Cloud (Anthropic managed).